`accountSettings` and `accountSettingsUpdate` are the Zoom Accounts API operations that get and update an account's settings. `getAccountLockSettings` and `UpdateLockedSettings` do the same for locked settings. The Accounts reference of the Zoom plugin for Claude lists their methods and paths as follows, with each pair sharing one path:

```
GET   /accounts/{accountId}/settings       accountSettings
PATCH /accounts/{accountId}/settings       accountSettingsUpdate
GET   /accounts/{accountId}/lock_settings  getAccountLockSettings
PATCH /accounts/{accountId}/lock_settings  UpdateLockedSettings
```